If a blocking item needs more time than remains before it is due, the deal team should see it first. Anthropic's claude-for-legal corporate-legal plugin expresses that condition as `(due date - today) < estimated time`, using a time-to-complete estimate that Claude is instructed to make for each blocking item. Items matching the condition are labeled at risk and lead every status report. The rule comes from the critical path analysis in the closing-checklist skill.